Recording a session, streaming it live and transcribing it live are tasks for which the Zoom Video SDK for Flutter has helpers, as described by the partner-built Zoom plugin in anthropics/knowledge-work-plugins. Messaging is served by a chat helper, listed together with a command channel. Other helpers deal with users and sessions, or with audio, video and share. The plugin, which helps Claude plan, build and debug Zoom integrations, lists all of these in its Flutter module map under the heading "Media and session helpers".